**`commands/<file>.md` naming in Claude Code plugins**

`commands/<file>.md` is the default path for a command, a single Markdown file the user runs by name, in a Claude Code plugin. The file becomes `/<plugin>:<file>`. Each subdirectory adds a segment to the name, so in the plugin `my-plugin` the file `commands/db/migrate.md` runs as `/my-plugin:db:migrate`. Command files accept the same frontmatter as skills, for instance a `description`:

```markdown
---
description: Summarize the repository
---

Summarize what this repository does in three sentences.
```